The Founder stage schedule at Code with Claude: Extended Tokyo (11 June 2026) included "Building AI-native across industries with NTT, Mizuho and Mercari" at 10:00 – 10:30. Tsukumo Labs Inc. was listed with "The last mile is the spec" at 13:15 – 13:45, and primeNumber Inc. with "Code less, query more with sub-agents and data" at 14:00 – 14:30, both presented in Japanese. Jarred Sumner of Anthropic was scheduled to give "Rewriting Bun in Rust" at 15:30 – 16:00.